An engineer counting harness bugs from Claude API responses should not count every thinking-binding mismatch. A harness, the application code that assembles requests, is at fault when it alters the conversation ahead of a replayed `thinking` block. Routing a turn to a different Claude model is not such an alteration, so the `model_binding_mismatch` entries that come after a switch stay out of the tally. The entry that does point at the harness comes from preserved thinking's prefix check and is called `prefix_binding_mismatch`.